**Vercel's eve: what is it, and how do I start using it with Claude?**

eve is an agent framework. Vercel's Claude Marketplace listing describes it as the open source framework for building frontier agents in plain English and TypeScript. To start building eve agents with Claude, run this command:

```
npx skills add vercel/eve
```

From there you build the agents with Claude and deploy them on Vercel. The listing says that Vercel ships them to production in seconds. Building and running eve agents is the first of the capabilities that Vercel names in its entry on the Claude Marketplace.